**`elicitation/create` with `mode: "url"` (MCP SEP-1036)**

`elicitation/create` is the JSON-RPC method a Model Context Protocol server uses to ask the user for something through the client. In SEP-1036 (created 2025-07-22, Final, kept as a historical record of the accepted design), setting `mode` to `"url"` makes it start an out-of-band interaction such as an OAuth authorization. This example asks the user to authorize GitHub repository access:

```json
{
  "jsonrpc": "2.0",
  "id": 3,
  "method": "elicitation/create",
  "params": {
    "mode": "url",
    "elicitationId": "550e8400-e29b-41d4-a716-446655440000",
    "url": "https://github.com/login/oauth/authorize?client_id=abc123&state=xyz789&scope=repo",
    "message": "Please authorize access to your GitHub repositories to continue."
  }
}
```